Google Cloud (Anthropic managed) exposes the Claude API's beta List Eligibility Lists endpoint under `claude.googleapis.com`, with the project in the path and the location `global`. Authentication is a bearer token printed by `gcloud auth application-default print-access-token`. The request also sends the `anthropic-version` and `anthropic-beta` headers. It returns the versions of the list named by `policy`, for Anthropic-approved platforms only.

```bash
curl -G https://claude.googleapis.com/v1/projects/$ANTHROPIC_GOOGLE_CLOUD_PROJECT/locations/global/claudeOrganization/invoke/v1/user_profiles/eligibility_lists \
    -H 'anthropic-version: 2026-10-21' \
    -H 'anthropic-beta: platform-efs-attestation-2026-11-05' \
    -H "Authorization: Bearer $(gcloud auth application-default print-access-token)" \
    -d 'policy=policy'
```